**Editor's markup: correcting a draft wiki page on CMEK for Claude Enterprise**

An IT team drafted an internal explainer on customer-managed encryption keys (CMEK), the arrangement in which a Claude Enterprise organization's data is encrypted with a key of its own. Four sentences needed fixing before publication.

*Draft:* "Everything in Claude is either encrypted with our key or shut off."
*Correction:* There is a third category. Anthropic's coverage distinguishes data under your key, features that are turned off or changed, and data that remains under Anthropic's key. Features that store data in that last category keep working, with the retired standalone Claude Design app as the one exception. Some of them can be disabled in **Settings**.

*Draft:* "Adding the key re-encrypts our history."
*Correction:* It does not reach backward. Whatever was written before the key took effect stays with Anthropic's key. Search indexes from that period also stay there until the indexed content is updated or deleted, and revoking your key leaves them unlocked.

*Draft:* "Files, backups and attestations are fully covered."
*Correction:* The first two are right: attachments in chats and in projects use your key, and backups and snapshots inherit it. Office agents, Claude for Outlook among them, belong on the covered list too. Security posture attestations are covered only in part, since your key encrypts the comments and nothing else in them.

*Draft:* "Ask an admin to enable Claude in Slack or Claude Code on the web if you need them."
*Correction:* Delete this line. Under CMEK, Claude declines Slack requests even after an admin turns the product on, and members cannot begin new Claude Code on the web sessions even after an owner enables it.